Searching Anthropic's side for a place to approve a new agent, a recycling contractor's developer finds nothing. His route-exception agent on Claude Managed Agents has its `wag` credential, and he wants the fleet vendor's MCP server to trust it.

With workload authorization grants (beta, available by request), that step happens at the other end. The response to creating the credential included an issuer URL, of the form `https://identity.anthropic.com/issuers/iss_...`, that identifies his organization. He registers it with the MCP server's authorization server and gives his agents access there.

The exact place differs from server to server. He should look in the vendor's documentation or admin settings for how to accept workload authorization grants, then enter the full issuer URL rather than part of it. After that, he references the vault at session creation as with any other vault.